Running Claude's browser actions in order and returning a result for each one is work you can write yourself, but in Python or TypeScript you should look at the SDK first. It offers a class that the tool runner can drive: the browser toolset class. That class is beta. The Claude API's browser use tool itself, which lets Claude control a browser your application runs and is declared as `browser_toolset_20260801`, needs no beta header.